A company that runs several Claude organizations and wants one place for single sign-on, SCIM directory sync, verified domains and groups can move those settings to a parent-level console at admin.claude.com. After enrolling, parent owners and admins handle them once for all organizations under the parent, and no longer from the admin settings of an individual child organization. The feature that provides this console is called centralized management, and it is in beta on Claude Enterprise plans.